**Q: I believe the sample Zoom bot doubles its wait between reconnect tries. Is that so, and where does the waiting happen?**

That's correct. The example bot in the Zoom plugin's Meeting SDK Bot (Linux) guide uses exponential backoff: it multiplies a configured base delay by `1 << (reconnectionAttempt - 1)`, a bit shift that gives 1, 2, 4 and so on. The code comment illustrates the result as 2s, 4s, 8s.

```cpp
int delay_ms = config.reconnect_base_delay_ms 
               * (1 << (reconnectionAttempt - 1));

std::thread([this, delay_ms]() {
    std::this_thread::sleep_for(std::chrono::milliseconds(delay_ms));
    attemptRejoin();
}).detach();
```

The waiting happens on a detached `std::thread`, which sleeps for `delay_ms` milliseconds and then calls `attemptRejoin()`, the bot's function for joining the meeting again.